"Please complete Step 3 first to generate intervention details (Sections 6-7)." This message is part of the error that Anthropic's clinical-trial-protocol skill (anthropics/healthcare repository) tells Claude to show, before exiting, when Step 3 is unfinished. It comes out of a check made ahead of any other work: `step_3_status` in `waypoints/02_protocol_metadata.json` must read "completed", and the files `waypoints/02_protocol_foundation.md` and `waypoints/03_protocol_intervention.md` must both exist. The check is the first action of Step 4, "Clinical Protocol Operations and Statistics".